**Questions and answers about the RavenDB plugin in the Claude marketplace**

*What kind of software is the RavenDB plugin?*
Its marketplace listing describes it as a diagnostics server for RavenDB that uses MCP, the Model Context Protocol by which an AI agent calls tools that a server exposes. The listing's exact wording is "A local, read-only MCP diagnostics server for RavenDB."

*Is it described as local or as hosted?*
The listing calls the server local.

*How many tools does the agent get?*
There are 21 tools in the RavenDB diagnostics server.

*Do any of those tools write to the database?*
According to the listing, all 21 are read-only, and the server itself carries the same label. An agent using the plugin reads information about RavenDB through these tools.

*What happens to secrets in connection strings?*
They are masked. The server returns JSON, and the listing states that "Connection-string secrets are masked in the returned JSON." The statement names one category of secret, the kind held in connection strings, and one place where the masking applies, the JSON that the server sends back.

*Are read-only access and masking the same thing?*
They are two separate properties of the RavenDB plugin. Read-only describes what the 21 tools can do, while masking describes how connection-string secrets appear in the output.

*How is the plugin added?*
The page at claude.com/marketplace/plugins/ravendb has an "Add to Claude" link, which opens in a new tab.